**If our AWS trust policy lists exact Claude Tag subjects, what happens when somebody starts using Claude in a new channel or a DM?**

A policy that lists exact subjects refuses every new agent until you add that agent's subject. An agent is the identity Claude presents in its token, and the token's subject ends with the agent's ID. New agents appear in these places:

- A new Slack channel gets its own agent, except in cases such as a public channel shared across workspaces in your Enterprise Grid.
- Each group DM gets its own agent.
- Each direct message from a member without a Claude account gets its own agent.

A `StringLike` condition on your Subject prefix followed by `*` behaves differently: it admits every agent in your organization.